An Enterprise administrator at an energy company runs an organization export hoping to recover a geologist's project files from a laptop that was reimaged. The files aren't in the export, and she wants to know why.

The geologist used the Claude Science desktop app, which has closed because Claude Science is now in Claude. That app kept member content in local folders, and Anthropic doesn't host a copy of them. Org Data Export and Custom Data Retention therefore don't reach those folders. They are governed by the organization's own endpoint tooling, like any other local application data, so that tooling is where she should look. Anthropic does receive some data from the app, including session transcripts, which are available to Enterprise organizations with the Compliance API enabled. Those transcripts aren't a hosted copy of the folders.